# Flashcards: support and terms for Claude structured outputs

Structured outputs are the Claude Platform feature that makes Claude's response follow a JSON schema sent with the request. Cover each answer and recall it before reading.

**Card 1. Is the feature in beta?**
No. Its status is stable.

**Card 2. Which supported platforms carry an Amazon or AWS name?**
There are three: Amazon Bedrock, Amazon Bedrock (bedrock-runtime) and Claude Platform on AWS. Structured outputs are stable on each.

**Card 3. Which four platforms complete the set of seven?**
They are the Claude API, Microsoft Foundry, Claude Models on Google Cloud (Anthropic managed) and Claude Models on Google Cloud (Google managed), all with stable status.

**Card 4. Which Claude Sonnet models are supported?**
The four are `claude-sonnet-5-6`, `claude-sonnet-5-5`, `claude-sonnet-5` and `claude-sonnet-4-6`.

**Card 5. How many Claude Haiku models qualify?**
Two qualify: `claude-haiku-5-5` and `claude-haiku-4-5-20251001`.

**Card 6. What do Claude Fable and Claude Mythos have in common here?**
Each is supported in three numbered versions. Fable has `claude-fable-5-2`, `claude-fable-5-1` and `claude-fable-5`, and Mythos has `claude-mythos-5-2`, `claude-mythos-5-1` and `claude-mythos-5`. Support also includes `claude-mythos-preview`.

**Card 7. Why does strict tool use share the retention terms of structured outputs?**
Strict tool use (`strict: true` on tools) runs on the same grammar pipeline, so the qualified zero data retention (ZDR) terms cover both.

**Card 8. What do those terms mean for a strict tool?**
Prompts and Claude's outputs are not stored. Only the JSON schema is cached, for up to 24 hours since last use. Restrictions apply to Covered Models.